**Import style in the Anthropic Python SDK**

The CLAUDE.md file of anthropics/anthropic-sdk-python, the contributor guide for Anthropic's Python SDK, requires relative imports for code inside `src/anthropic`. Contributors always write this form:

```python
from ..._models import BaseModel
```

The absolute form `from anthropic... import` is never used there. Imports also belong at the top of the module. A lazy import is allowed only with a comment explaining why, for example that it keeps an optional or host-only dependency out of `import anthropic`.